Ruth, a site reliability engineer, installed Claude Code on her Linux desktop with a release older than v2.1.361. Ever since, she has launched it by typing the full path, `~/.local/bin/claude`, expecting some update to make plain `claude` work.

Waiting won't help. Installers before v2.1.361 left PATH, the list of directories the shell searches, unchanged, and Claude Code updates don't modify it either. What does work is running the install command again, which has the installer add Claude Code to her PATH:

```bash
curl -fsSL https://claude.ai/install.sh | bash
```

Two cautions apply. Some setups require adding Claude Code to PATH yourself, and a reinstall doesn't handle those. And if Ruth wants to stay on her current release channel or version, she should use the command that installs that channel or version.